Brendan Kereiakes, a product lead at ClassDojo, said in Anthropic's case study that safety considerations were paramount in selecting an AI model, given ClassDojo's responsibility to protect children's data and maintain trust. His description of Claude, with no version named, was: "Claude handles inappropriate prompts gracefully, maintaining context better, and staying within age-appropriate guardrails without constant supervision."